The `code` field on a `remote_tool_result` Control block in Anthropic's Compliance API remote session messages explains why the server refused a tool request meant for the user's computer:

- `no_approval`: no matching approval was found.
- `policy_refused`: a policy, setting or limit disallows it.
- `trusted_device_required`: a trusted device was not confirmed.
- `unbound`: a linked computer was not confirmed.
- `tool_host_no_live_grant`, `bind_surface`, `not_served`: this route could not carry it, and the session can have another.
- `serving_disabled`: requests were not being sent then, or this one was canceled.
- `invalid_request`, `unsupported_protocol`: the request was unreadable.

More values may be added.